The job worked on Monday. On Tuesday a ski resort's developer refactored the shared HTTP client so that it set only a short list of headers, and now every call that lists the resort's Claude Enterprise connectors comes back 404 Not Found.

The refactor dropped the beta header. The Connectors API, part of the Admin API, is in beta for Claude Enterprise organizations, and each request must carry `anthropic-beta: ce-connectors-2026-09-16`. Without that header, the connector endpoints answer 404 Not Found, so a correct path looks like a wrong one. The fix is to restore it on every connector call:

```http
GET /v1/organizations/connector_requests
anthropic-beta: ce-connectors-2026-09-16
```

One limit can't be solved with a header: organizations with HIPAA readiness enabled don't have access to the Connectors API. A Compliance Access Key making these reads needs `read:compliance_org_data`, with the Compliance API on.